Splitting a craft-brewery inventory tool's Java code into a one-time setup class and a per-job class, a developer has five settings left over: approval behaviour, two internet switches, the environment to run in, an async option and a label for each run.

Claude Managed Agents (beta) divides them between two calls. The permission policy and the `web_fetch` / `web_search` settings are configured on the agent's toolset, inside `client.beta().agents().create(...)`, so they go in setup. The `auto` policy needs Java SDK 2.63.0 or later. The environment ID, async tools setting and title are given when a session is created, so they go in the per-job class:

```java
client.beta().sessions().create(SessionCreateParams.builder()
    .agent(agent.id())
    .environmentId(environment.id())
    .asyncTools(BetaManagedAgentsSessionAsyncToolsEnabledParams.builder().build())
    .title("Keg count reconciliation")
    .build());
```